**List Workspaces isn't returning our default workspace. Bug?**

No, that is the expected behavior. On Claude Platform, the List Workspaces endpoint leaves out the organization's default workspace unless you ask for it. To have it included, pass this parameter with the request:

```
include_default=true
```

The default workspace is the one that every organization has and that cannot be renamed, archived, or deleted. It does have an ID with the `wrkspc_` prefix, like the workspaces you create yourself, so its absence from the list doesn't mean it lacks an identifier. If you are building an inventory that should cover the default workspace, make sure the call sets `include_default=true`.